**Worked example: how the `cais` provider fits into Claude for Financial Advisors**

Anyone adapting Anthropic's Claude for Financial Advisors plugin to read another third-party system can follow the pattern of the `cais` provider folder.

**Step 1: the connector.** A connector links the plugin to the system. The contributing guide says to add one only when a skill actually reads from it. It is declared a single time in `.mcp.json` and described in `README.md`.

**Step 2: the provider folder.** Each provider gets one folder, named as its connector is keyed in `.mcp.json`, with files named by job:

```
providers/<provider>/<job>.md
providers/cais/ask-caisey.md
```

Such files hold what changes along with the provider's system: the wording of a question, the conversation a question belongs in, and the handling of an answer that only this provider gives.

**Step 3: the skills and agents.** These stay generic. They describe connector behaviour in general terms and never one provider's, so details particular to `cais` belong under `providers/cais/`.

**Step 4: the read.** `source-extract`, which performs the plugin's reads of a connected system, lists `providers/` ahead of its first call and reads the folder matching the system it was sent to. For a connected research platform, `research-read` does likewise as it searches for the topics a skill hands it.

**Step 5: the checks.** Before pushing, confirm that `.mcp.json`, `.claude-plugin/plugin.json` and `.claude-plugin/marketplace.json` are valid JSON and that relative paths referenced from any `SKILL.md` exist. A pull request that touches `.mcp.json` has every connector URL probed by the `check-mcp-urls` workflow.